**Rules as files: the design of the hookify plugin**

The hookify plugin, published in Anthropic's claude-plugins-official repository under the MIT License, stores each Claude Code hook rule as a markdown file. A rule's name, event type and pattern sit in YAML frontmatter at the top of a `.local.md` file in the project's `.claude/` directory, and the message to display follows beneath it.

Because a rule is a file, managing rules mostly means managing files. The frontmatter key `enabled` acts as a switch: setting `enabled: false` suspends the rule temporarily, and setting `enabled: true` brings it back. A user who prefers not to edit the file can run `/hookify:configure`, which enables and disables existing rules through an interactive interface. Deletion is an ordinary file removal, as in `rm .claude/hookify.my-rule.local.md`. To view the full set of rules, the user runs `/hookify:list`. Disabling therefore keeps a rule's definition available for later, whereas deleting discards it.

The software behind these files is light in its demands. It runs on Python 3.7+ and draws solely on the standard library, which means there are no external dependencies.

Markdown is the documented rule format, and the hookify README names JSON support, in addition to markdown, among its future enhancements. The same list contains four other ideas: severity levels that would separate error, warning and info, a rule templates library, an interactive pattern builder, and hook testing utilities. The README presents all five as future work. It also invites anyone who finds a useful rule pattern to consider sharing example files by pull request.